An archived Smart Report (an aggregate analysis of Claude usage) can come back to the organization's default report list. Either an organization admin brings it back, or the delegate who ran it does; delegates are members permitted to run reports on a limited scope. In the Compliance API activity feed (`GET /v1/compliance/activities`), this restoration shows up with the report's `report_id` under the type `claude_insights_report_unarchived`.